The marketing team at a furniture retailer has had an AI teammate in its workspace for a week, and Noor admits she hasn't used it. She can't think what to ask, and she doesn't know what a reply would look like.

For someone with Claude Tag already in the workspace, Claude Academy offers "Tasks to try with Claude Tag in your workspace". It is a catalog of tasks to try handing to Claude Tag, and each entry shows two things: the prompt that starts the task and what comes back. Noor can browse the catalog, pick a task close to her own work, see the expected result in advance, and send the listed prompt to Claude Tag. The catalog belongs to the collection "Building effective human-agent teams".